For building a managed agent for the first time, the Claude Academy course Claude Platform 101 has a lesson called "Building your first managed agent". Just ahead of it is a lesson titled "What are managed agents?". These two lessons together form the part of the course that goes by the name "Managed Agents".